Auditing a repository, analyzing data, teaching concepts and reporting ecosystem issues are four of the ten subjects covered by skills in one Claude Code plugin on the claude.com marketplace. The remaining six are menus, transforms, generators, checks, objects and schemas. All ten are named in the listing for Infrahub, the plugin meant to help people who develop on top of Infrahub.